**Q: What does a complete `anthropic_federation_rule` look like?**

*Need one for GitHub Actions deploys triggered from main. Show me the arguments?*

Here is a rule for the Anthropic Terraform provider on the Claude API:

```hcl
resource "anthropic_federation_rule" "deploy" {
  name      = "research-deploy"
  issuer_id = anthropic_federation_issuer.github.id
  match = {
    claims = {
      repository_id       = var.github_repository_id
      repository_owner_id = var.github_repository_owner_id
      ref                 = "refs/heads/main"
      event_name          = "push"
    }
  }
  oauth_scope = "workspace:developer"
  target = {
    service_account = { service_account_id = anthropic_service_account.ci.id }
  }
  workspace_id = anthropic_workspace.research.id
}
```

When a push to the repository's main branch starts a workflow run, the run trades its OIDC token for a short-lived access token that acts as the targeted service account in the workspace. The `match` block checks individual claims instead of the token's subject, because GitHub Actions writes the subject in more than one format. The issuer, service account and workspace it references are separate resources in the same configuration.